Why would a request finish without a single word? A developer whose photo-album app writes one-line captions from text notes hit this on Claude Haiku 5.5. He had kept the output cap tiny because captions are short, and some Messages API responses now ended with `stop_reason: "max_tokens"` and no text.

The cap covers more than the visible answer. Claude Haiku 5.5 runs adaptive thinking unless it is turned off, even when the request doesn't set `thinking`, and that thinking counts toward `max_tokens`. With a small limit, the reasoning can use up the allowance before the caption begins.

He has two remedies. One is to raise `max_tokens` so there is room for thinking as well as the caption. The other is to choose a lower level in `output_config.effort`, which makes Claude Haiku 5.5 think less and lets it skip thinking entirely on simpler requests.